**Q: What files should I have ready for employment-legal cold-start?**

Bring two things: the current version of your employee handbook and a set of recent employment documents. The cold-start-interview skill in the employment-legal plugin of Anthropic's claude-for-legal repository calls these seed documents, and it asks for them in Part 3 of its interview.

The skill describes this step as the most important part of setup. Its prompt to the user explains why: "I want to see how your team actually works, not just what your policies say." The handbook shows what employees have been promised, while the recent documents, such as termination memos and offer letters, show what the team does in practice.